**Malformed permission rules: `Bash(ls) x` and `Edit(C:\dir\(name)\**)`**

`Bash(ls) x` is a Claude Code permission rule with text after its closing parenthesis. Rules of that shape never matched anything and were silently ignored until Claude Code 2.1.260 (September 3, 2026) started reporting them as invalid settings. The release also improved the settings error for rules like the following, making it suggest an unambiguous spelling:

```
Edit(C:\dir\(name)\**)
```

In that rule, `\(` is read as an escaped parenthesis, not as a path separator.